An engineer at a cosmetics retailer worries that items left in the cart by one test will leak into the next, and that a network error will wipe a good saved run. The live executor built by `/author-commerce-evals`, a command of the commerce-builder Claude Code plugin, gives every case a fresh agent, backend and memory store. It drives the case's turns and writes a JSON outcome holding the transcript, tool calls with results, `ui` events with payloads, per-turn timings, and the end state: the cart and memory, or the change ledger. Cases run concurrently with client retries and backoff, and an errored run never overwrites an existing recording. A case can run several trials against a pass threshold. Injection cases, which plant hostile instructions in a listing, seed that listing into an eval-time backend or overlay.